The charter of the MCP Agents Interest Group, a Model Context Protocol (MCP) community group, lists two discussion topics. The first is the Agents Extension evaluation and recommendation, whose champion is TBD. The second is a two-level agent definition proof of concept, championed by @LucaButBoring and @madhaviai. Both have the status In Progress, and neither has a target date.